**window.zoomCampaignSdk.native**

`window.zoomCampaignSdk.native` is the bridge object that the Zoom plugin's Android JS bridge pattern defines so that JavaScript in a WebView can call Android methods. The plugin is partner-built and sits in Anthropic's knowledge-work-plugins repository. The object holds two handlers, and each exposes a `handle` function. `exitHandler` takes no argument and calls `AndroidExit.handleExit()`. `commonHandler` receives an event `e` and calls `AndroidCommon.handleCommon(JSON.stringify(e))`, so the Android side gets the event as a JSON string.

```javascript
window.zoomCampaignSdk.native = {
    exitHandler: { handle: function() { AndroidExit.handleExit(); } },
    commonHandler: { handle: function(e) { AndroidCommon.handleCommon(JSON.stringify(e)); } }
};
```